**`content_hash`**

`content_hash` is a string on the `org_library_submission_resolved` activity in the Compliance API feed (`GET /v1/compliance/activities`), the record of a decision on a skill or plugin submitted to the organization library. It holds the SHA-256 digest, in hex, of the submitted version's archive as it was submitted. It is a digest of the content and never the content itself. The field is set only on a record whose `publish_completed` is true, and it may be empty even on such a record.